**Briefing for quality managers: shifts and timing in `root-cause-capa` output**

*Subject.* The `root-cause-capa` skill belongs to Claude for Manufacturing, a plugin in Anthropic's claude-plugins-official repository. This briefing covers how it directs Claude to handle time.

*Risk ranking.* The skill's time-alignment reference names time alignment, together with shift boundaries, as the highest-risk correctness issue in the whole plugin, and calls time alignment the skill's highest-risk failure mode. It reasons that the timeline is most of the work in a root cause investigation, and that a wrong one produces a spurious correlation stated with confidence, a worse outcome than no result.

*Shift boundaries.* A shift that crosses midnight belongs to one production day. Which day is a per-plant rule captured by the `onboarding` skill. When that rule is wrong, clustering by shift silently inverts. Night-shift events fall on the wrong day, and the pattern check reports a difference between shifts that is really a difference in bookkeeping.

*What the evidence appendix should contain.* Two timing items are expected there. One is the shift boundary rule, stated so that the quality manager can compare it with their own knowledge of the plant. The other is the result of alignment verification, which Claude is told to complete before any pattern check and to report as evidence rather than assume.

*When the clocks cannot be reconciled.* Claude is told to decline the correlation but still report what is known, which is often a great deal. Clustering of failures by lot is one such analysis, since it does not depend on the clocks. The reference considers this response more useful than a correlation because it separates the conclusions that survive from those that do not.